**Comparing the two causes of an empty first scrape in QuickDesign Spy Brands**

`quickdesign spy add`, a command of the QuickDesign CLI, registers a brand in the Spy Brands competitor ad library and reports an initial `ad_count` alongside `{ success, data: brandRow, suggestedCategory }`. The order of work explains how an add can succeed with zero ads. QuickDesign's backend, the BFF, resolves a numeric Facebook page ID, rules out duplicates by `facebook_page_id`, reads the canonical name from a 1-ad probe, picks a category, builds a kebab-case slug and inserts the row with `idx=9999` (newest-first sort). Only after that insert does it run `fetchEnrichAndSaveBrandAds()` inline. That function accounts for the roughly 10-second call: it uses the Meta API with a Playwright fallback, enriches ads with creative previews and upserts them.

The QuickDesign skill distinguishes two causes of `ad_count: 0`.

| | No active ads | Failed scrape |
|---|---|---|
| Cause | The brand has no active Meta ads | The scrape silently failed or timed out |
| Typical case, per the skill | Premium or editorial brands like Aimé Leon Dore | A 504 on the Playwright fallback path |
| Ad Library page | Empty | Shows ads |
| Brand row | Fine | Otherwise correct |
| Claude's response | Accept the result and move on | Flag it to the user as a known follow-up |

The test that separates them is to load the brand's page in Meta Ad Library in a browser:

```
https://www.facebook.com/ads/library/?active_status=active&view_all_page_id=<page_id>
```

Claude flags a failed scrape rather than retrying it because the CLI has no `quickdesign spy refresh-ads` subcommand yet.